**Code review question: my colleague wants a default branch in our permission switch. I've covered `always_allow`, `always_ask` and `auto`, so isn't that dead code?**

Your colleague is right. A client that processes Claude Managed Agents tool-use events should be written to tolerate an `evaluation.type` or a `reason_code` that it doesn't recognize. `evaluation.type` names the permission policy that produced the outcome, and `reason_code` (such as `high_risk` or `indeterminate`) accompanies `ask` and `deny` outcomes under `auto`. Both need a fallback that doesn't crash. In Python, with the event as a plain dict:

```python
evaluation = event.get("evaluation") or {}
policy = evaluation.get("type")
if policy not in ("always_allow", "always_ask", "auto"):
    print("unrecognized or missing evaluation type:", policy)
outcome = event.get("evaluated_permission")
```

The `.get` calls also cover events where `evaluation` is absent.